**Q: With plain JIT in Claude, no groups mapped, does unassigning someone in our IdP delete them from the org?**

Not automatically. Under Just-in-time (JIT) provisioning without group mappings, a person removed from your Anthropic app in the Identity Provider (IdP) can no longer log in to Claude or Claude Console, but they stay in the user list until they attempt to log in or someone removes them manually.

The automated part of JIT is joining. Anyone assigned to the Anthropic IdP app is provisioned at their first login with the User role, and each new member takes one of your available seats. Changing a member's role or seat type afterward is a manual job in this mode.